**I always thought CLAUDE.md was a single file in my repo. If there are others, which one does Claude Code pick?**

It doesn't pick one. CLAUDE.md can live in four locations, and Claude loads all of them together at launch. The files stack, and nothing gets dropped.

The four locations are:

- **Managed policy:** the org-level file that your platform team controls.
- **User:** your personal preferences, applied across every project on your machine.
- **Project:** the file checked into the repo and shared with your team.
- **Local:** your personal notes for one repository, ignored by git.

The file you were thinking of is the project CLAUDE.md. Having it does not displace the other three, so instructions from your organization, your user file and your local file are in play alongside it.